Min-jun Hill maintains an open-source desktop assistant that already connects to Model Context Protocol (MCP) servers. Users keep asking for long-running jobs that finish in the background, and he needs a plan to put in the project's tracker.

Asynchronous execution is covered by Tasks (`io.modelcontextprotocol/tasks`), an official MCP extension. Adding any extension to an MCP client takes four steps:

1. Review the extension's specification.
2. Declare support in the `extensions` field of the `io.modelcontextprotocol/clientCapabilities` sent in each request's `_meta`, and read the server's `extensions` from its `server/discover` response.
3. Implement the extension's protocol requirements.
4. Submit a pull request to update the MCP Extension Support Matrix.

Step two matters because extensions are opt-in: his assistant uses Tasks only when both it and the server declare support.